**Raw response access in the Anthropic TypeScript SDK**

Raw response access was added to the client of the Anthropic TypeScript SDK (anthropic-sdk-typescript) in version 0.6.0, released on 2023-08-12. It gave calling code a way to reach the raw response object behind a request to the Claude API. Version 0.6.0 had two other features: the client began detecting browser usage, and the types of the streaming params were improved.